Two siblings who run a landscaping firm want different things. Eli wants Claude signed out of his Google account for the off-season and expects to sign back in next spring. Dana has stopped using Google Drive and wants it gone from her Claude account.

Both start at claude.ai/customize/connectors/yours and select **Google Drive** to open the connector's page.

Eli selects **Disconnect**, found on the page or in its three-dot menu, which signs Claude out of Google. When spring arrives, he connects Google Drive again from the Connectors directory at claude.ai/customize/connectors and signs in to his Google account.

Dana opens the three-dot menu and selects **Remove**. That option takes the Google Drive connector off her account.